**Q: I'm prepping our supervisors for Claude for Manufacturing onboarding. What will Claude ask about shifts, and do we answer once for both our sites?**

Part 2 of the time interview in `time-config.md` asks four questions:

1. The shift pattern (two 8s, three 8s, two 12s, 4-on-4-off or something else), with the actual clock start times and not just the count.
2. When the production day starts.
3. Which day a shift that crosses midnight belongs to.
4. What counts as planned production time.

With more than one site, you answer per site. Claude is told not to carry one site's answers over to another silently, and the plugin's `config-profile.md` explains the inheritance rule.